**Where in the pipeline should token masking run?**

*Designing a Claude API chat service. Plan: send the turn, store it, then let a background job mask anything that looks like an access token.*

Move the masking ahead of the first send. A `thinking` block carries a `signature` recording the conversation before it, and on replay the API checks that this earlier content is unchanged. A job that rewrites turns Claude has already received changes that content, so thinking produced afterwards stops matching. Text masked before it first goes out never has to change. After-the-fact removal is still correct when a secret does slip through: take it out, then delete the `thinking` and `redacted_thinking` blocks following its first appearance. It just shouldn't be the routine path.